To support follow-up questions, the author of a language-practice chat app rebuilds Claude's last turn by hand. The Python code joins every `delta.thinking` piece into one string, joins every `delta.text` piece into another, and sends both back with the learner's next message. The app streams thinking summaries (summaries of Claude's reasoning) from the Claude API on `claude-opus-5-6`, using `thinking={"type": "adaptive", "display": "summarized"}`.

That reconstruction loses something. A thinking block holds a signature as well as its summary, and in a stream the signature comes last, after the summary text. Code that gathers only the printable text never captures it.

To continue the conversation, build the final message with the SDK's helper, which keeps the signature. The event loop can go on printing `thinking_delta` and `text_delta` text for the learner, while the helper-built message is the one carried into the next turn.